**Q: In the Zoom Video SDK for Windows, is `frame` in `VideoSourceCapability` a frame index? And what do the audio and video status structs tell me?**

It isn't an index; `frame` is the frames per second, sitting beside `width` and `height`, all `unsigned int`. The Windows API reference in the partner-built Zoom plugin of Anthropic's knowledge-work-plugins repository defines two status structures as well. `ZoomVideoSDKVideoStatus` has the booleans `isOn` (video is transmitting) and `hasSource` (a camera is available). `ZoomVideoSDKAudioStatus` has the booleans `isMuted` and `isAudioConnected`, plus `audioType` of type `ZoomVideoSDKAudioType`.

```cpp
struct VideoSourceCapability {
    unsigned int width;
    unsigned int height;
    unsigned int frame;  // FPS
};
```